`aws-external-anthropic:CreateInference` heads the list of actions in a custom IAM policy for real-time inference on Claude Platform on AWS with SigV4 authentication. It is allowed on workspace ARNs together with four other actions, as shown below. The policy also allows `aws-external-anthropic:ListWorkspaces`, `sts:TagGetWebIdentityToken` and `sts:GetWebIdentityToken` on `"*"`, in other statements. An API key caller additionally needs `aws-external-anthropic:CallWithBearerToken`.

```json
{
  "Effect": "Allow",
  "Action": [
    "aws-external-anthropic:CreateInference",
    "aws-external-anthropic:CountTokens",
    "aws-external-anthropic:GetModel",
    "aws-external-anthropic:ListModels",
    "aws-external-anthropic:GetWorkspace"
  ],
  "Resource": "arn:aws:aws-external-anthropic:*:*:workspace/*"
}
```